**`ClaudeAgentOptions` and `Options`**

`ClaudeAgentOptions` in Python and `Options` in TypeScript hold the fields that control how the Claude Agent SDK's agent loop runs. Through them you can limit how many turns the loop takes, how much it costs, how deeply Claude reasons, and whether tools require approval before running. The turn limit, for example, is the field `max_turns` on `ClaudeAgentOptions` and `maxTurns` on `Options`.